**Q: I'm writing a TypeScript agent and want it to act like Claude Code while also following our project's CLAUDE.md conventions. What does the call look like?**

Combine two options in the TypeScript Claude Agent SDK. The `claude_code` preset supplies the system prompt that the Claude Code CLI uses, and `settingSources: ["project"]` loads the project-level CLAUDE.md file with your conventions. Import `query` from `@anthropic-ai/claude-agent-sdk` and iterate over its messages with `for await`:

```typescript
import { query } from "@anthropic-ai/claude-agent-sdk";

const messages = [];

for await (const message of query({
  prompt: "Add a new React component for user profiles",
  options: {
    systemPrompt: { type: "preset", preset: "claude_code" },
    settingSources: ["project"]
  }
})) {
  messages.push(message);
}
```

The two options are independent: setting sources decide whether CLAUDE.md loads, and the preset has no say in that.